Anthropic's curriculum model for Claude training has three steps:

1. Teach the signature move first, the gateway behavior that most reliably lifts other fluency indicators for that product.
2. Advance along the Description spectrum, the range of options for shaping what Claude gives you.
3. Revisit Discernment, the evaluation of what Claude gives back, at every step.

Each learning experience, whether a formal module or a quick team session, should reinforce the product's signature move, introduce learner-relevant features and close with a Discernment check, a "now question it" step.